Queued `user.message` events suit chat bridges built on Claude Managed Agents, where a person fires off quick follow-ups. In this TypeScript sketch, `openStream` and `sendMessage` are the application's own helpers for opening the session's SSE stream and posting a message:

```ts
const stream = await openStream(sessionId);
await sendMessage(sessionId, "Summarize the README");
await sendMessage(sessionId, "Actually also check the CONTRIBUTING guide");
await sendMessage(sessionId, "And compare the two");
```

The agent processes the three in order and answers them as a coherent turn, which the client reads from that stream.